`EmailSyncService.syncEmails()` is the TypeScript method in the Listeners specification of the email-agent demo (anthropics/claude-agent-sdk-demos) that processes new mail. It fetches the new emails and loops over them. Each email is first saved to the database with `storeEmail(email)`, and only then passed to `checkEvent` with the event type `"email_received"`. Listeners (event-driven scripts) registered for that event run and call context methods as needed.

```typescript
async syncEmails() {
  const newEmails = await this.fetchNewEmails();

  for (const email of newEmails) {
    await this.storeEmail(email);
    await this.listenersManager.checkEvent("email_received", email);
  }
}
```